# Design note: choosing Claude Console workspaces for a program

When Anthropic issues a program to an organization (a verification program, or access to a model that might not be generally available), an organization Admin has to decide which Claude Console workspaces will use it. Four properties of programs shape that decision.

**How the program attaches.** The program's card under Organization settings > Programs says whether it applies automatically or needs workspaces assigned. An Admin should read the card first, since it determines whether there is an assignment to plan at all.

**Where the traffic originates.** A program takes effect only for API traffic from workspaces that meet its requirements. Work that depends on the program has to send its requests from such a workspace. Requests from a workspace that falls short of a requirement are not covered, even though the organization holds the program.

**Whether the default workspace is allowed.** Some programs cannot be assigned to the default Console workspace. A team that runs everything in the default workspace may find that the program does not work there, and the remedy is to assign a different workspace or to create a new one.

**How many members count.** Some programs carry a seat cap on the organization's grant. Going over the limit costs the assigned workspaces their access until the organization is under the limit again. Recovery consists of reducing the number of members counted toward the grant and checking once more.

The default-workspace restriction and the seat cap hold for some programs and not for all, while the rule about qualifying API traffic holds for programs in the Console generally.